**Q: Which API call renames a Claude Tag Bundle or edits its instructions?**

Use Update Bundle, a beta endpoint in the Claude Tag organization part of the Claude API: `POST /v1/organizations/claude_tag/bundles/{bundle_id}`. A Bundle is a named set of access that Claude can use in a Slack channel or workspace, and this endpoint changes three things about it: the name (`display_name`), the `description`, and the `instructions`. A rename looks like this:

```bash
curl https://api.anthropic.com/v1/organizations/claude_tag/bundles/$BUNDLE_ID \
    -H 'Content-Type: application/json' \
    -H 'anthropic-version: 2026-10-21' \
    -H 'anthropic-beta: experimental-claude-tag-2026-10-21' \
    -H "Authorization: Bearer $ANTHROPIC_API_KEY" \
    -d '{"display_name": "Support tools"}'
```

Fields that you omit keep their current values. Some Bundles are managed in claude.ai, and an update of one of those returns HTTP 400.